**Q: As far as I can tell, Slack's Claude-based AI only searches and summarizes text that's already there. Does it do anything else?**

It does more than search and summarize. Anthropic's customer case study on Slack lists a further category, productivity-boosting tools, among the Slack AI features enhanced by Claude models. Here Slack's AI acts as an intelligent assistant with two named jobs: helping users build workflows, and creating detailed meeting notes from Slack huddles. The case study says these tools provide real-time advantages within the platform. They appear alongside AI-Powered Search, Instant Summaries, and AI-Generated Recaps as the four areas where Claude supports Slack's AI.